OAuth tokens inside tunneled requests become readable to anyone who can stand up a proxy that Anthropic accepts as yours. In a Claude Enterprise MCP tunnel, an Owner's account is sufficient for that. So is a connect token when it's combined with either a setup token or a private key, where the key belongs to your certificate authority (CA) or to your server certificate. Encryption between Anthropic and the proxy, the TLS session, doesn't help once the attacker's proxy is trusted. This category of risk is called an impersonation threat.